A Zoom Video SDK session can need a password, or the password given can be wrong, and the Zoom plugin's Linux example has one delegate callback for each case. Both are passed an `IZoomVideoSDKPasswordHandler*`, which the example's `BotDelegate` class names `handler`. The callback for the first case is `onSessionNeedPassword`, and the one for the second is `onSessionPasswordWrong`.

```cpp
virtual void onSessionNeedPassword(IZoomVideoSDKPasswordHandler* handler) override;
virtual void onSessionPasswordWrong(IZoomVideoSDKPasswordHandler* handler) override;
```